**Q: I assumed Claude Code's built-in verbs mod only matters in the interactive terminal. Does it do anything elsewhere?**

That assumption is out of date. Claude Code 2.1.333 changed the built-in verbs mod so that it also runs in `-p`, in the SDK, in Desktop and in the IDE extensions.

The same release extended what the off switch reaches: turning the verbs mod off now applies to conversations exported from VS Code. So someone who disables the mod and then exports a conversation from VS Code will have that choice reflected in the export, which is behavior that arrived with 2.1.333.